**`no identity issued` from `spire-agent api fetch jwt`. Registration entry exists. Why?**

The caller is probably wrong, not the entry. The SPIFFE Workload API attests the process that calls it, so you get a JWT-SVID (the signed identity token) only when that process matches a registration entry. An unattested host shell returns `no identity issued`, and this is the most common failure when verifying SPIFFE federation with the Claude API.

On Kubernetes, run the command inside a pod that satisfies the entry's selectors and has the SPIRE Agent socket mounted. `kubectl exec` is one way in. On a VM or a bare-metal host, run it as the user or process that matches the entry's `unix:` selectors.